Students of a sailing school chat with a tutor built on `claude-opus-5-6`. The developer has settled on an effort level, the main control over how often and how deeply Claude thinks, but tide and passage questions still get too little thought. She wonders where an extra instruction should go.

Adaptive thinking on the Claude API, in which Claude determines whether to reason on each request, accepts guidance from the prompt. Such guidance is for the case where Claude still thinks too little or too much at the chosen level. Its position sets its reach. A line in the system prompt applies to every turn of the conversation. A line at the end of a user message steers that single turn, and the cached prompt stays as it is.

Since only the passage questions need more care, she appends `Please think hard before responding.` to those user messages.